**Q: We're moving to Claude apps gateway sign-in. Will the MCP servers we provide still be delayed or skipped at startup, the way they can be with server-managed settings?**

Neither problem applies. With gateway sign-in, Claude Code loads the policy before the session starts, so servers provided through `managedMcpServers` aren't delayed or skipped.

The two cases you avoid both come from delivery through server-managed settings. On a machine with cached settings, Claude Code withholds the cached key until the server confirms the settings for the session. On a first launch with nothing cached, a `claude -p` run that has already started can finish without the provided servers. Gateway sign-in removes both the wait and the skip. The `managedMcpServers` key still requires Claude Code v2.1.259 or later.